Per-model defaults on Claude Platform define what a request does when `thinking` or `effort` is left out. They change across releases, and so do two related things: parameter support, meaning whether a model accepts `effort` and at which levels, and feature availability on Amazon Bedrock, Vertex AI or Microsoft Foundry. None of these should be assumed or written into a cost guide as fixed. Each answer is read from current documentation or from the live Models API at the time the question comes up.